`external_user_details` and `programs` are nested objects on a user profile in the example response of `GET /v1/user_profiles`, a beta endpoint of the Claude API. The first holds `account_status`, `country`, `email_hash`, `entity_type`, `name_hash`, `onboarded_at` and `reference_id`. The second holds `cyber` (with `requirements`, `status` and `tiers`) and `efs`.

```json
"external_user_details": {
  "account_status": "active",
  "country": "US",
  "email_hash": null,
  "entity_type": "business",
  "name_hash": null,
  "onboarded_at": "2024-11-02T08:15:00Z",
  "reference_id": "user_12345"
}
```